Mei maintains an open-source library and added a "Start debugging with Claude Code" link to her GitHub README. After she pushes the change, the words appear as plain text and nothing can be clicked.

Her link is a Claude Code deep link, a URL beginning with `claude-cli://` that opens Claude Code in a terminal. GitHub-rendered Markdown does not allow the `claude-cli://` scheme. In a GitHub README, issue or wiki, `[label](claude-cli://...)` shows only its label, with no clickable link, and the URL is removed. Pull requests behave the same way.

The workaround is to put the deep link in a code block, so that readers can see the URL and paste it into their browser's address bar:

```text
claude-cli://open?repo=acme/payments&q=review%20open%20PRs
```